# Support reply: "My Go app started thinking after I left Opus 4.8"

Hello Tomasz,

You wrote that your Go program never sets `Thinking`, yet Claude began reasoning before it answers once you moved from Opus 4.8 to Claude Opus 5. This is expected. On Opus 4.8 and Opus 4.7, an unset `Thinking` field in `anthropic.MessageNewParams` meant no thinking. On Claude Opus 5, the same empty field runs adaptive thinking, where the model decides when and how much to reason.

Start with how you read the response. With thinking, the Anthropic Go SDK returns `anthropic.ThinkingBlock` items ahead of the final `anthropic.TextBlock`, so the first item may not be your answer. Switch on the type instead:

```go
for _, block := range resp.Content {
    switch b := block.AsAny().(type) {
    case anthropic.ThinkingBlock:
        fmt.Println("[thinking]", b.Thinking)
    case anthropic.TextBlock:
        fmt.Println(b.Text)
    }
}
```

If you prefer no thinking, Claude Opus 5 lets you ask for that explicitly:

```go
Thinking: anthropic.ThinkingConfigParamUnion{OfDisabled: &anthropic.ThinkingConfigDisabledParam{}},
```

One condition applies. Effort, set with `Effort` under `OutputConfig`, has to be `high` or lower. `high` is the default on Claude Opus 5, so an untouched request qualifies, whereas raising it to `xhigh` or `max` while thinking is disabled gets a 400.

You also mentioned Claude Opus 5.6 as your next step. The disable line cannot go with you: on Claude Opus 5.6, Claude Sonnet 5.6 and Claude Opus 5.5 it returns a 400 regardless of effort. On those models, remove it and turn `Effort` down from the default of `medium` when you want lighter reasoning.

Regards,
Ines